The Claude IP allowlist is checked at two moments for MCP tunnels in Claude Enterprise: when setup runs and when a tunnel client connects. Anthropic performs the address check. If a tunnel client is already connected when the allowlist changes, the change applies at that client's next connection, which happens within 24 hours.